**`createdAt`, `lastUpdatedAt` and `ttlMs` on an MCP task**

These three fields are required by the Model Context Protocol (MCP) tasks extension in the task that a server returns for a long-running Claude Code `tools/call`. `ttlMs`, the task's time to live in milliseconds, may be `null`:

```json
{
  "resultType": "task",
  "taskId": "build-7f3a9c2e",
  "status": "working",
  "createdAt": "2026-10-22T14:03:07Z",
  "lastUpdatedAt": "2026-10-22T14:03:07Z",
  "ttlMs": null
}
```

Claude Code doesn't use `ttlMs` as a cutoff on its side. A task whose `ttlMs` has passed isn't dropped for that reason.